**`tool_removal` and `tool_addition` for mode changes**

`tool_removal` withdraws a tool and `tool_addition` re-offers one during a Claude API conversation. They let an application enter a mode such as plan or read-only without swapping the tool list in place. The mode's instructions should arrive as an appended message, leaving the system prompt unchanged. This matters on models with preserved thinking, such as Claude Fable 5.2, Claude Mythos 5.2 and Opus 5.5+, where each `thinking` block's `signature` records `system`, `tools` and earlier messages. Replacing either `system` or `tools` in place invalidates the reasoning already produced.